**Q: I've been trying to make the `SKIP` in my tunnel client's `doctor` output turn into `OK`. Which setting am I missing? (MCP tunnel, Claude Enterprise.)**

None, if you mean the `path` lines. They start with `SKIP` because the `auth` check is the one that tests the connection, so the word doesn't signal an error and there is nothing to fix.

You do still need to read those lines. `doctor` shows how the tunnel client connects to Anthropic, and the forward proxy check passes only when each of the two `relay.anthropic.com` hostnames has a `path` line that names your forward proxy. The `OK` that you're looking for belongs at the start of each hostname's `auth` line.